**What a proxy must pass through for Bedrock streaming**

A gateway or proxy in front of Amazon Bedrock can make Claude Code reject streamed responses with a content-type error, or drop to non-streaming replies that show up only when complete. Both are cured by the same gateway change: leave the response body and its headers unmodified. Bedrock's stream is a binary event stream labeled `Content-Type: application/vnd.amazon.eventstream`, and the responses that need this passthrough are those from `InvokeModelWithResponseStream`.